The effort parameter (`output_config.effort`) controls how many tokens Claude spends per response. Microsoft Foundry (hosted on Azure) lists it for the Messages API only, on seven models: Claude Opus 5.5, Claude Opus 5, Claude Opus 4.8, Claude Sonnet 5.6, Claude Sonnet 5.5, Claude Sonnet 5 and Claude Haiku 5.5. That is shorter than the list for Microsoft Foundry (hosted on Anthropic), and it has no Claude Fable or Claude Mythos model.